A copy editor at a travel magazine owns a plugin that applies the house style guide, and its files are synced from a Git repository. She pushes a fix an hour before the issue closes and worries about what she will have to work with while the new commit is being checked.

A Claude Platform change on January 7, 2027 addressed this moment. Git-synced updates to member-owned plugins became able to wait for their content scan, and during the wait the member keeps the version of the plugin they already have.

Her case meets both conditions of the change: the plugin is owned by a member, and its update arrives through Git sync. While the update waits for its scan, she still has the earlier version of the style-guide plugin. A fix that does not show up right after a push may simply be waiting on that scan.